**Q: How do I delete a federation issuer? I see nothing called `delete` on it in the Anthropic TypeScript SDK.**

The methods listed for `client.organization.federation.issuers` include `archive` rather than a delete. It takes the issuer's ID, sends a POST to the `/archive` sub-path and returns the `FederationIssuer` type.

```
client.organization.federation.issuers.create({ ...params }) -> FederationIssuer
// POST /v1/organizations/federation_issuers
client.organization.federation.issuers.retrieve(federationIssuerID) -> FederationIssuer
// GET /v1/organizations/federation_issuers/{federation_issuer_id}
client.organization.federation.issuers.update(federationIssuerID, { ...params }) -> FederationIssuer
// POST /v1/organizations/federation_issuers/{federation_issuer_id}
client.organization.federation.issuers.list({ ...params }) -> FederationIssuersPageCursor
// GET /v1/organizations/federation_issuers
client.organization.federation.issuers.archive(federationIssuerID) -> FederationIssuer
// POST /v1/organizations/federation_issuers/{federation_issuer_id}/archive
```

All five work under /v1/organizations/federation_issuers. Every method returns a `FederationIssuer` except `list`, which returns a `FederationIssuersPageCursor`.